# Note to a new support engineer: follow the bucket

Welcome to the team. We offer Enterprise Frontier Safeguards (EFS) to our customers through Claude Platform, and a bucket is held either by us or by the customer. Several tickets get easier once you know which bucket is involved.

Suppose that you try to read a message and get a 404 error. Find out who holds the bucket. When it's us, search the bucket for that message's Transcript. When it's the customer, the review is theirs.

Before you retry that 404, check two things. If you used an access token on a message in the organization that carries our customers' traffic, it can't read that message. If the message came from a workspace linked to a user profile, now or in the past, no key and no access token can read it. Repeating the call changes neither result.

A 403 error when you respond to a Safety Case follows similar logic. Ask whether the customer reviews that Safety Case from their own bucket. If so, leave the response to them.

The bucket also matters for user profiles that Anthropic hasn't approved. In a workspace with EFS on, their requests can be refused with a 400 error such as `storage_not_approved`, but some might go through. EFS still applies to the ones that do, and their safety data is held in that workspace's bucket. Don't tell anyone that a profile is approved just because its requests weren't refused, and don't use that error to search for unapproved profiles.